A gardening-advice app attached saved customer notes to its agent's sessions. Runs complete normally, yet the agent finds the notes folder empty and nothing it writes is there next time.

The notes live in a Managed Agents (beta) memory store, and the self-hosted worker is the `ant` CLI. That worker does not mount memory stores. A session with one attached still runs, but `/mnt/memory/<store-name>/` holds nothing and no changes sync back.

The CLI poller can stay. Keep `ant beta:worker poll --on-work <script>` on the host, where the script starts a sandbox per session, and run the SDK worker inside that sandbox with `EnvironmentWorker.handle_item()`. This Python method services one already-claimed work item without polling. In an `--on-work` container it needs no arguments, since its IDs, key and secret fall back to environment variables. The sandbox must be Linux or macOS with a writable `/mnt/memory`.